**I'm skimming Anthropic's "The AI investment firm" guide before a meeting. What does the back-office chapter actually cover?**

That chapter of Anthropic's guide "The AI investment firm" deals with engineering, data, and security, and it sets out four main use cases. The first is running Claude Code under the firm's controls. The second is building systems for agents as well as people, which means making the firm's data available to agents as tools. Third comes modernizing legacy systems, starting with Claude mapping what an old system does. The fourth is working with Claude across the software lifecycle, from writing code and tests to reviewing changes and checking them for security issues.